**Q: So here's my situation. Our client handles both old and new MCP versions, and one stdio server we launch just sits there after `server/discover` and never replies. Another one returns an error I don't recognize. What am I supposed to conclude?**

Treat both as legacy servers. In the stdio transport of MCP specification 2026-07-28, a server is legacy if it doesn't respond to the probe within a reasonable timeout, or if it returns an error that isn't a recognized modern JSON-RPC error. Since your client supports both eras, it falls back to the `initialize` handshake that legacy versions require. Check for modern errors first: `UnsupportedProtocolVersionError`, for example, comes from a modern server and must not trigger the fallback.